**Looping over `transcripts` without crashing**

*Python. How defensive must I be when iterating a Safety Case's `transcripts` list?*

Plan for three gaps. In Enterprise Frontier Safeguards (beta), each entry describes one message that Anthropic wants investigated. `object_key` is `null` if Anthropic kept no copy. The Transcript object it points to can be absent from your bucket. And `user_profile_id` may be left out, even if you sent a user profile.

```python
for entry in case["transcripts"]:
    message_id = entry["item_id"]
    profile = entry.get("user_profile_id")  # key can be missing
    key = entry["object_key"]
    if key is None:
        print(message_id, "no copy kept")
        continue
    print(message_id, profile, key)  # the object may still be absent
```

`item_id` is the message's ID, the same value as the `id` of the Messages API response. Have the step that fetches the object handle a missing one.